**Going through the tool names for Claude's Atlassian connector, a few don't mention any particular app. Which ones are those?**

Alongside its tools for Jira, Confluence, Teamwork Graph and Loom and its `search` tool, the Atlassian connector for Claude (Atlassian's Rovo MCP Server) lists six general tools:

- `atlassianUserInfo`
- `getAccessibleAtlassianResources`
- `discover`
- `executeRead`
- `executeWrite`
- `executeDestructive`

These six appear first in the tool list on the Claude marketplace page. The same rules cover them as the rest of the connector: every action runs with your existing Atlassian permissions, your organization admin's Rovo MCP server settings control which read, write and delete operations are available, and every tool call is recorded in the organization's audit log.